Claude Tag, which adds Claude to a Slack workspace as a member, can respond in a channel even when nobody tags Claude. This applies to the kinds of untagged messages that you name. You tell Claude which types of messages it should answer, and Claude can then reply to messages of those types without a tag.